**Not validated** is the heading in `FINDINGS-TRIAGE.md` under which the Claude Security plugin's Vulnerability Triage places the findings that it rejects. A rejection isn't proof that a finding is false. The triage, which checks an existing list of findings against your code in Claude Code, is more likely to reject a real finding when your list describes it in only a few words, so review these entries yourself.